**First time using a beta feature on Claude Platform. What's a beta header, and which one do I need to set tool permission policies on an agent?**

A beta header gives you access to experimental features and new model capabilities before they become part of the standard API. For permission policies in Claude Managed Agents, the required one is:

```
managed-agents-2026-04-01
```

It is the only beta header required for permission policies, the settings (`auto`, `always_ask`, `always_allow`) that control which agent toolset, MCP and custom tool calls can run. The feature is in beta on every model, so the choice of model doesn't move it out of beta.